`JsonElement` is the type of a `required` one-value property in v13 of the Claude API C# SDK (API version `2026-10-21`). The constructor fills it in, which is how `TextBlockParam.Type` already behaved. Delete assignments such as `Type = BetaManagedAgentsTextBlockType.Text`. For the beta text block, either of these forms is valid:

```csharp
new BetaManagedAgentsTextBlock { Text = "Hello Claude!" };
new BetaManagedAgentsTextBlock("Hello Claude!");
```

The second form exists because a class left with one required property gains a constructor that takes it.